Giving one group different access to Claude-made designs and slide decks than the rest of an organization is done in that group's permission policy, whose settings take precedence over the organization-wide ones in Claude Desktop on third-party (3P). The policy has the same switches as the organization level. Those organization-level switches are in the Enterprise Admin Console under **Organization settings > Desktop 3P > Capabilities**: **Artifacts** goes on first, the **Design** and **Slides** switches then show beneath it, either or both can be enabled, and **Save changes** finishes the setup.